**How big is the Zoom Events API, and which areas have the most operations?**

The inventory in the partner-built Zoom plugin (in Anthropic's knowledge-work-plugins repository) counts 90 endpoint operations across 52 path templates, grouped under 17 tags. A tag is a named group of related operations. Sessions is the largest with 15 operations, followed by Video On-Demand with 9, Ticket Types with 8 and Reports with 7.

Events and Exhibitors have 6 operations each. Event Access, Hubs, Speakers and Tickets have 5 each. Attendee Actions and Video On-Demand Registrations have 4 each, and Files has 3. The smallest tags are Co Editors, Emails, Registrants and Videos, with 2 operations each.